In the template of the change-request skill in Anthropic's Operations plugin, Business Justification explains why the change is needed, for example cost savings, compliance, efficiency or risk reduction. Impact Analysis then rates Users, Systems, Processes and Cost as High, Med, Low or None, with details for each. Risk Assessment gives one row per risk:

```markdown
| Risk | Likelihood | Impact | Mitigation |
|---|---|---|---|
| [Risk] | [H/M/L] | [H/M/L] | [How to mitigate] |
```